Engineers can spend their time on genuinely hard cases rather than "the mechanical 80%" when a test hands back only suggested edits, records it couldn't resolve and questions it wants answered. Uriah Israel said in Anthropic's August 2026 "Claude Code guide for startups" that Cainex's back-test works this way. It catches regressions before release by running a candidate change over random samples and a golden set of verified answers. Since several codings of one medical record can be acceptable, string matching is not used; semantic matching against accepted sets, a judge separating real errors from different valid paths, and Claude Code's own comparisons do the checking.